The four Ds of Claude Academy's AI Fluency for K-12 Educators course are Delegation, Description, Discernment, and Diligence, and they play out dynamically in practice. An educator working through a task with AI adjusts along the way, loops back, and course-corrects, just as real work actually goes. The lesson "Tying it all together" shows this on a real teaching task.